**How to turn on Unified Claude for a Team plan and find its spend limit**

This guide is for admins of Claude Team plan organizations. Unified Claude is the feature that combines chat and Claude Cowork in one conversation. Two areas of Organization settings matter for it: Capabilities holds the switch, and Usage holds the organization-wide spend limit.

**To turn the feature on**

1. Open Organization settings > Capabilities.
2. Find the setting named Chat and Cowork unified.
3. Turn it on.

**To keep the feature off**

Select Keep disabled before December 1, 2026. Anthropic's changelog states that Chat and Cowork unified turns on by default on that date unless an admin has selected Keep disabled before then. Leaving the setting untouched therefore does not keep Unified Claude off past the date.

**To check how extra work is billed**

1. Confirm whether your organization has turned on usage credits. Each member has a seat allowance, which is the usage that the member's seat covers. With usage credits on, work beyond that allowance is billed at standard rates.
2. Open Organization settings > Usage. Any organization-wide spend limit is set there, and billing for work beyond the allowance runs up to that limit.
3. See whether per-member limits are offered to you. Anthropic says that they are also available for some organizations, so not every admin should expect to find them.